**Q: Since the Claude Enterprise MCP tunnel reaches into our network anyway, can I add routes for a dashboard and a plain REST service too?**

No. Routes, the entries that map a name to an internal URL, should point only at MCP servers that require OAuth. A dashboard, a REST service, or an MCP server without OAuth doesn't qualify.

One other kind of server is allowed: the authorization server for those MCP servers, when sign-in needs it. It needs a route in two situations, both so that OAuth sign-in can go through the tunnel. The first is when the authorization server is inside your network. The second is when its source-IP allowlist blocks Anthropic.